Priya runs customer operations. In her team's Slack channel, Claude looks up tickets in the helpdesk system without trouble. In the new escalations channel, the same request gets a reply saying Claude has no access to that service, and she suspects the connection is broken.

The likelier explanation is how Claude Tag, which brings Claude into Slack, applies access. A connector, the link between Claude and an outside service, is applied per place. A channel gets a connector from one of three sources: the channel's own page in admin settings, its workspace, or a bundle (a group of items such as connectors and repositories) that applies there. Priya's team channel has the helpdesk connector through one of these, and the escalations channel likely has it through none. The fix is to apply the connector to the escalations channel.